The charts reference in Anthropic's claude-tag-oncall plugin reserves colour for problems. Normal activity is grey. Each kind of problem gets one distinct hue, never a shade of a shared hue, and at most three hues are used. Series are labelled at their line ends and not in a legend; an on-chart legend appears only where the spec for a particular chart calls for one.